**What is Anthropic's Snowflake case study about?**

It is a customer case study titled "Snowflake powers enterprise data intelligence with Claude." Anthropic lists Snowflake as a large software company located in North America, and the product it uses is the Claude Platform. The story describes how Snowflake lets enterprises use Claude to gain improved insights from both structured and unstructured data while maintaining rigorous security standards. Much of it concerns Snowflake's integration of Claude into Cortex Analyst, a tool that Snowflake customers use to ask questions of their data in natural language.